**Installing JavaScript, Python, Ruby, Rust, Go and JVM packages in Claude Code cloud sessions**

A new Claude Code cloud environment lets sessions reach pypi.org and files.pythonhosted.org for Python, crates.io and rustup.rs for Rust, and rubygems.org for Ruby. JavaScript installs can use registry.npmjs.org, registry.yarnpkg.com and jsr.io, while JVM builds can use repo1.maven.org, maven.google.com, services.gradle.org and plugins.gradle.org. Go has proxy.golang.org and sum.golang.org, though `go get` may fail for a module anyway. These hosts belong to the default allowed domains, granted by **Allow package managers** under **Limited** access. The unified HIPAA configuration has separate rules to check.